**What an eval task asks of a model**

An evaluation task, or eval task, is a prompt paired with a rule for deciding whether a model's answer passes. The `eval-audit-and-sweep` skill from Anthropic's "Picking the Right Model" workshop includes a checklist, `references/audit.md`, that Claude follows when auditing such tasks. Several of its checks ask whether a task measures the skill its author intended.

The first concerns where difficulty comes from. A task can look hard only because it is worded obscurely. If the underlying problem is easy once decoded, the score measures prompt-deciphering rather than the target skill. When the difficulty lives mostly in the phrasing, Claude suggests a rewrite that states the problem plainly and lets the problem itself be hard.

A related fault appears in agentic tasks that ask a model to diagnose or fix something. A prompt that already contains the log line, the failing test name or the relevant file has handed over the investigation. It tests whether the model can read a hint, not whether it can find one. The checklist prefers giving the agent only what a user would plausibly report and letting it fetch the rest.

A task can also bundle too much. One that needs retrieval, reasoning and formatting to pass scores 0 when any of the three breaks, so a failure does not show what failed. That is fine for a headline end-to-end number, but Claude flags it when the user wants to know why systems differ.

Tasks should also resemble real use. Claude compares a handful of them with the user's production traffic or intended use case, because synthetic toy tasks often fail to predict behaviour on messy real inputs, and vice versa. Any obvious divergence is named upfront so that readers can calibrate how far the results will transfer.